**When Claude Code reads shell environment variables**

Shell environment variables are read by Claude Code at startup. Once `claude` is running, changing one of them has no effect on that session; the new value is used the next time `claude` is launched. This rule concerns variables that come from the shell. Values under the `env` key of a settings file behave differently, since a running session reapplies them when the file changes, except for features that read their variables once at startup.